**Capping how much fetched text enters an agent's context**

To limit how many tokens of text a single web fetch call adds to a Managed Agents agent's context, set `max_content_tokens` on the `web_fetch` entry in the built-in toolset's `configs`. The cap works per call and covers text only, so a PDF or other binary content is not limited by it. The field is optional and takes an int32 or null. Configure it with the Claude API's beta `POST /v1/agents` endpoint and `anthropic-beta: managed-agents-2026-04-01`; 5000 here is illustrative.

```json
{
  "type": "agent_toolset_20260401",
  "configs": [{"name": "web_fetch", "max_content_tokens": 5000}]
}
```